After deploying the Claude apps gateway on Cloud Run, a cloud administrator named Kwame copied the address ending in `run.app` into the config. Developers who run `/login` in Claude Code can't sign in.

The cause is the address. `/login` rejects public addresses, and the `*.run.app` URL resolves to one. Claude Code makes this check because a gateway can push settings to users' machines, including hooks that run shell commands, and the check helps keep users from accidentally signing in to a malicious gateway on the public internet.

Kwame should put an internal load balancer in front of the service and set the gateway's `public_url` to that load balancer's `https://` origin. One exception applies: the Cloud Run URL is usable if `*.run.app` resolves privately on his network, through Private Service Connect and a Cloud DNS private zone.